**What's the caching difference between top-level effort and per-message effort on the Claude Messages API?**

A mid-conversation change of the top-level effort can invalidate all or part of the prompt cache, because that setting shapes the rendered prompt. The per-message form of effort keeps the cache.

There is a condition attached: the per-message form only helps on the models and `thinking` settings that accept it. Don't assume it is available for every Claude model or every `thinking` configuration. Confirm support for the combination you run before designing around it.

After adopting it, verify the result in your own traffic. `cache_read_input_tokens` should be nonzero in responses that follow an effort change. Cache invalidation is silent, so the usage fields are where a problem shows up.